When Microsoft Entra refuses the whole token request from Claude Desktop's local Microsoft 365 connector with the error `AADSTS65001`, check whether the connector is asking for a scope that lacks admin consent. A single such scope is enough to cause the refusal, because Entra does not drop it and issue the rest. The scopes to look for in the entry's `scope` field are `ChannelMessage.Read.All`, `OnlineMeetingTranscript.Read.All`, `User.Read.All`, and any OneNote scope. Each should receive admin consent in Microsoft Entra before being listed.